**Order of work: a first MCP tunnel install on a network with a forward proxy**

Sequence matters when a Claude Enterprise MCP tunnel is installed for the first time and its connections to Anthropic must cross an HTTP forward proxy. The forward proxy work comes before the Helm setup or the Docker Compose setup begins.

**First, secure the network path.** Get the address of a proxy that allows the stack's connections to Anthropic. Where the organization keeps an IP allowlist, add an entry for the proxy's egress address.

**Second, learn whether the proxy intercepts TLS.** A proxy that doesn't intercept needs three steps in total: set its address, configure it, and continue the deployment. A proxy that does intercept forces a choice about the tunnel's two tokens.

- Exempt the tunnel client, and the proxy sees only the setup component's requests and its setup token.
- Inspect all connections, and the proxy can read the connect token as well. Don't take this option unless you trust the proxy with both tokens.

**Third, gather build tools if you need them.** Building images for TLS interception calls for Docker, cosign 3 or later, a container registry, your choice of certificate option, and the proxy's root certificate authority (CA) certificate, in the copy that your network team holds.

**Fourth, set the address if there is a file to put it in.** The proxy's address goes in the `HTTPS_PROXY` environment variable, which is written into the install's own files: `values.yaml` on Helm or `docker-compose.yaml` on Docker Compose. A team that hasn't written those files skips this step. A team that is retrying after a failed setup may already have them, along with `.env` on Docker Compose, and edits them now.